Cognition, the company behind the autonomous AI software engineer Devin, was founded on a bet that agents should run in the cloud for hours at a time. During the company's first year, the models weren't there yet. Silas Alberti, Cognition's SVP of Research, said in a July 10, 2026 claude.com article that Claude Fable 5 makes the full version of that bet viable, and some of it is already in the product.